# Briefing: Claude Marketplace additions of November 4, 2026

**What happened.** On November 4, 2026, Anthropic announced new agents and products on Claude Marketplace. The additions span four areas: security, developer infrastructure, creative work and productivity. As of that announcement, the marketplace held over 25 partner agents and products.

**What the marketplace is.** Claude Marketplace is where teams find partner tools and services that help them get more from Claude. A buyer can browse every agent and product listed there and can request to buy from any listing.

**Who was added.** Fourteen partners supplied the new listings, which Anthropic sorted into four groups:

| Group | Partners |
|---|---|
| Securing code and systems | Chainguard, Checkmarx, Cyera, Rubrik, Tanium |
| Development infrastructure for engineering teams | Datadog, Netlify |
| Marketing and creative work | AirOps, Runway, Webflow |
| Productivity apps | Asana, Glean, monday, Zoom |

Security was the largest group with five partners, and development infrastructure was the smallest with two.

**How payment can work.** Enterprise customers that are eligible can put a portion of their committed Anthropic spend toward these partner solutions. Two limits sit inside that statement: it applies to eligible enterprise customers, and it covers a portion of the commitment. The effect is that one commitment can be used across both Claude and partner products. That holds in two situations, when the customer is buying something new and when it is expanding with a platform it already uses.